**`CLAUDE.md` and rules files when PR Steward is self-hosted**

`CLAUDE.md` and rules files reach PR Steward from limited places in a self-hosted environment. PR Steward, which pushes fixes to pull requests, doesn't load either kind of file from the runner, and it doesn't load them from the runner's checkout of the pull request. A managed `CLAUDE.md` isn't loaded either. Anything that PR Steward should follow belongs on the repository's default branch.